**How do I figure out which public benchmark matches my research?**

*There are several science benchmarks and I can't tell which is relevant to me. Does the Claude Academy course for scientists give a method?*

Yes. In AI Fluency for Scientists (beta), you go to your course chat and ask Claude which benchmark, meaning which standard test for AI models, is nearest to your work. The prompt is:

```
Which public AI benchmark is closest to my work? Give me the link. Tell me what it tests, describe one task without copying it, and list the parts of my work that it does not test.
```

The last request matters because a score tells you only about what the benchmark tests.